**Q: I'm new to managing this stuff. We blocked Bash for Claude Code a while ago, and now someone says Claude won't run shell commands in Cowork. I assumed those were two separate products?**

They are more closely linked than they look. Cowork (local mode) in Claude Desktop runs Claude Code on the member's computer, so the Claude Code managed settings on that machine apply to Cowork tasks too. A `permissions.deny` rule that denies `Bash` with no pattern, meaning the whole tool, also stops Claude from running shell commands in Cowork.

Look for the rule in the computer's `managed-settings.json` file or in the Claude Code policy from your device management tool, which are the two places Cowork tasks read. The rule stops applying to Cowork if the Claude Desktop policy sets `requireCoworkFullVmSandbox` to `true`.